**Java developer here. What fields do I get when a Managed Agents workflow moves into or out of a phase?**

Entering a phase produces `workflow_run.phase_started`, and leaving one produces `workflow_run.phase_ended`. Claude Managed Agents (beta) delivers both on the session's stream when the agent has dynamic workflows turned on.

Each event includes `workflow_run_id` and `workflow_run_phase_id`, which Java exposes as `workflowRunId` and `workflowRunPhaseId`. The ending event has a third field, `phase_started_id`, or `phaseStartedId` in Java. If your team works in other languages too, PHP spells these `workflowRunID`, `workflowRunPhaseID` and `phaseStartedID`, while C# and Go use `WorkflowRunID`, `WorkflowRunPhaseID` and `PhaseStartedID`. The phases declared for the run appear earlier, in `phases` on `workflow_run.created`.